Reviewing a bookkeeping agent for a chain of garden centers, a new engineer finds three odd things in its sandbox: a background worker process, a step that redeems a credit, and a token borrowed from an outside contractor's Claude account. She wonders whether any of them needs attention.

All three do. The agent runs on Claude Managed Agents (beta) in a cloud sandbox with `limited` networking, and its `allowed_hosts` setting lets code reach `api.anthropic.com`. The Claude API rejects some calls from such sandboxes, and the restrictions matter when you:

* Run a self-hosted worker inside the sandbox
* Redeem a fallback credit from sandbox code
* Use a key or token from another Claude organization in sandbox code

She should move the affected calls out of the sandbox. The API accepts many restricted calls before December 14, 2026, so that is the date to beat.